A research lab has a dozen compute servers, and its scientists reach them through Claude Desktop SSH sessions. Amara, who maintains the monitoring, sees Claude Code telemetry arriving but can't tell which server each session ran on. She wants a chart of metrics split by machine.

Claude Code offers two ways to identify the remote machine. One is setting `OTEL_RESOURCE_INCLUDE_HOST=1`. The other is naming each machine in a custom attribute through `OTEL_RESOURCE_ATTRIBUTES`, such as `host.name=build-7`.

They differ in where the name lands. With `OTEL_RESOURCE_INCLUDE_HOST=1`, `host.name` appears only in the OTLP resource block. A custom attribute arrives in the resource block and, by default, also on metric datapoints and events. Since Amara needs the name on datapoints, the custom attribute is her choice. Either variable goes in the managed settings file on the remote machine, in the `env` block that turns telemetry on.